**Q: People say neighbouring Claude tiers overlap in cost. Is there actual data, or is it folklore?**

There is data, from one measured program. The top tier at low effort was run twice and compared with the mid tier at medium effort. Its per-run cost was about 0.8× the mid tier's on one draw and about 1.5× on the other, and it solved more cases both times.

Two limits apply. The mid-tier configuration was drawn only once. And the program never observed a search missing the cheaper option: the mid tier also failed the quality floor (the minimum acceptable eval score), so a sweep climbing from the bottom would have escalated anyway. The result shows that the hazard exists, and you should re-measure on your own eval.